**How to turn on sign-in from Claude Code in the Enterprise Admin Console**

Claude Code in the terminal and in VS Code picks up Enterprise Admin Console settings only after a developer signs in to your organization. That sign-in is controlled by the switch **Allow sign-in from Claude Code in terminals and IDEs**. It is off by default and has no effect on Claude Desktop. Until you turn it on, a sign-in attempt shows `You chose an organization that is managed in Anthropic's Enterprise Admin Console`, and Claude Code doesn't save the sign-in.

Start with a pilot group if you can, then choose the case that matches your setup.

1. **Pilot group.** This route needs your organization to have a parent organization. Go to **Organization settings > People > Permission policies** and open the group's policy. Turn on the switch in the **Claude Code** section, then click **Save changes**.
2. **Everyone.** Go to **Organization settings > Products > Claude Code**, turn on the switch, and click **Save changes**.
3. **Gateway or Amazon Bedrock proxy whose sign-in flow is `broker`.** Don't use the two routes above. Take the last step of the procedure "Allow browser sign-in where your gateway uses the Entra broker". That step, **Turn on both switches**, works for a group or for everyone.
4. **In-app Workforce Identity or Entra ID sign-in whose flow is `broker`.** If you want Claude Code (2.1.345 or later) to sign developers in with the browser, complete the first two steps of that same procedure and then take its last step. Browser sign-in is optional here. With only the first switch on, model requests are signed with each developer's own Google Cloud or Azure credentials.